# Design note: the settings check before a unified Claude rollout

Unified Claude brings chat and Cowork together for Claude Enterprise. The second stage of its recommended rollout, after the security review starts, is a pass through the organization's settings. Admins confirm that **Chat** and **Cloud code execution and file creation** are on, and they review six areas: network egress, connectors, sharing, remote control, approvals and Efficient mode.

Each area matches a complaint that employees are likely to bring to the helpdesk. The first five are below, with their settings in Organization settings.

| Area | Setting | What the employee reports |
|---|---|---|
| Network egress | Allow network egress, under Capabilities > Code execution | Claude can't reach a website during a task |
| Connectors | Connector policies; Always allow for connector tools | A connector is blocked, or asks for approval every time |
| Sharing | Share chats; Share cloud sessions | A conversation can't be shared |
| Remote control | Remote control; Require Trusted Devices | The computer can't be used from web or mobile |
| Approvals | Whether Automatically approve mode is allowed | Claude keeps asking to approve actions |

Three details change how the table is read. Network egress is off by default for Enterprise, so it needs a deliberate decision if tasks should reach websites. Sharing takes two switches: a conversation that used its sandbox is shareable only with both of them on. Remote control is checked at two levels, the organization setting and the member's role, and Require Trusted Devices may need the person to verify the device. The same two-level check applies to **Scheduled tasks** when someone can't create a scheduled task.